**Q: Our product UI already lives in a React component library. What's the most direct way to get it into Claude as a design system?**

Run this command in Claude Code:

```
/design-sync
```

It reads your tokens and components directly, and it works best for product design systems in code. Use it when your design system already exists as React components. The result is a Claude design system, which captures the colors, typography, components, and layout patterns that Claude applies to new designs and decks. For a brand design system made of fonts, colors, and guidelines, asking Claude in a chat is the better fit. Design systems are in beta on Pro, Max, Team, and Enterprise plans, and an Enterprise owner has to turn them on.